"I know the ticker and the price I want, but what else does the system need?" asks a treasury analyst who wants one price set on a token for a stretch of days in TRES Finance. The tres-cost-basis skill in the TRES Finance plugin for Claude Code does this with the `bulkFiatEdit` mutation. It needs the asset's numeric `assetClassId`, which is found by first querying `assetClass` by symbol, plus `currency`, `startDate`, `endDate` and a `unitPrice` given as a Float. The Boolean `updateExistingFiat` is optional. The call returns `success` and `message`, and the skill has Claude confirm the parameters with the user before running it.

```graphql
mutation BulkFiatEdit(
  $assetClassId: Int!,
  $currency: Currency!,
  $startDate: Date!,
  $endDate: Date!,
  $unitPrice: Float!,
  $updateExistingFiat: Boolean
) {
  bulkFiatEdit(
    assetClassId: $assetClassId,
    currency: $currency,
    startDate: $startDate,
    endDate: $endDate,
    unitPrice: $unitPrice,
    updateExistingFiat: $updateExistingFiat
  ) {
    success
    message
  }
}
```